Ruth has inherited a Windows webinar tool from a colleague who left. While tracing a bug she needs to find where the SDK defines its enums, and where it defines the types for unprocessed audio and video, and the file names look alike to her.

The Zoom Video SDK for Windows splits these definitions across three core headers. The Zoom plugin's Windows API reference, in the repository anthropics/knowledge-work-plugins, labels them:

```cpp
#include "zoom_video_sdk_def.h"              // Structures, enums
#include "zoom_video_sdk_platform.h"         // Platform definitions
#include "zoom_sdk_raw_data_def.h"           // Raw data types
```

For structures and enums she opens `zoom_video_sdk_def.h`. For raw data types she opens `zoom_sdk_raw_data_def.h`, whose name begins with `zoom_sdk_` and lacks the word `video`, so a file search for `zoom_video_sdk_*` would miss it. The remaining header, `zoom_video_sdk_platform.h`, holds platform definitions.